**Making ownership and direction clear in a process diagram**

Readers of a process diagram may need to tell which team owns each part, or may want it to run across rather than down. Color coding handles the first need: sales could appear in blue, customer success in green and implementation in orange, and colors can mark stages as well as owners. Switching a top-to-bottom layout to left-to-right handles the second. Claude makes these style changes to a flowchart when asked in a follow-up message.